**Q: I saw something called Antwork in the Claude marketplace. What does it actually do?**

Antwork is a social-media plugin listed at claude.com/marketplace/plugins/antwork. According to its listing, it lets you plan, draft, schedule and publish social posts across 14 networks from chat. That covers the steps from deciding what to post, through writing the copy and setting a time, to publishing, all from the conversation. Instagram, TikTok, LinkedIn and YouTube are among the 14 networks that Antwork names, and the listing page has an "Add to Claude" button for the plugin.